Teachers use a curriculum-mapping chat tool to align a year of lessons with learning standards. In the developer's prototype, the main agent copies each helper's output into the next helper's prompt, and it can't answer the teacher until all the relaying is done.

Dynamic workflows, part of multiagent orchestration in Claude Managed Agents (beta), remove that relay job. Claude writes a program that orchestrates the agents, and the program passes context and results from one agent to another without Claude's direct involvement.

The main session thread is left free. It can keep talking with the teacher about next week's lesson, and it can check in on one running workflow or several, say one for math and one for science, and report their progress. Workflows are enabled by default under the `multiagent_20261001` type, which Amazon Bedrock does not offer. Every agent in a run uses tokens, so set a session budget.